Two similar-sounding options let a team run parts of Anthropic's beta agent harness on its own systems. If the goal is for the sandboxes to sit on infrastructure the team controls, the option is self-hosted execution, using self-hosted sandboxes. If the goal is to bring the complete service onto the team's infrastructure, the option is called self-hosted Claude Managed Agents.